**Q: With the Claude TypeScript SDK running in a browser, do I have to attach the special browser header myself? And once it's attached, is my key protected somehow?**

You don't add it by hand. When you set `dangerouslyAllowBrowser` to `true`, the TypeScript SDK sends `anthropic-dangerous-direct-browser-access: true`, the header that the Claude API requires on requests made directly from a browser.

The option doesn't protect the key. The key is in the page's code, readable by anyone who uses the page, and that exposure is acceptable only in certain cases. The option also can't get past organization or workspace settings that block browser requests, which reject the call even with the header. For a typical web app, keep the credential on your own back end and call Claude from there.